**Worked example: a weekly agency review with Adspirer Marketing Analytics & Attribution**

Consider a hypothetical analyst at an agency who reviews two clients using Adspirer Marketing Analytics & Attribution, a Claude marketplace plugin built for agencies and in-house teams.

The first client advertises on Google, Meta, TikTok, LinkedIn, Microsoft Advertising and ChatGPT. The plugin's tools for those platforms are `google_ads_analytics`, `meta_ads_analytics`, `tiktok_ads_analytics`, `linkedin_ads_analytics`, `bing_ads_analytics` and `chatgpt_ads_analytics`, and its Google measurement tools are `google_analytics`, `google_search_console` and `google_tag_manager`. The analyst asks for blended ROAS (return on ad spend across channels), cost per acquisition by campaign and spend pacing against budget. Follow-up questions cover week-over-week and month-over-month trends and which channel actually drove a conversion. The listing names each of these as a question that the plugin answers.

Next, the analyst switches to the second client without leaving the conversation, since moving between brands and accounts is supported. This client advertises on Amazon and Walmart, which `amazon_ads_analytics` and `walmart_ads_analytics` cover. Multi-account and multi-marketplace reporting is available, as is client reporting across the agency's whole book.

For this client the analyst requests wasted-spend and anomaly analysis. It surfaces keywords, ad sets, placements and ASINs (Amazon's product identifiers) that spend without converting, flags abrupt movement in cost per click or conversion rate, and sets current performance against prior periods.

Suppose that one placement turns out to spend with no conversions. The plugin cannot pause it, because it can neither create, modify, pause nor spend anything. Acting on the finding is campaign execution, for which the listing names Adspirer Search Ads, Social Ads or Retail Media Ads.